**A green check mark that claims too much**

Aisha's team makes a support-ticket MCP App that renders in Claude. After an agent clicks "Draft a reply", the app marks the ticket "Read by Claude" as soon as the call returns without complaint. Agents report tickets carrying that mark even though they never approved the request.

The mark rests on a misreading of `app.sendMessage` in the MCP Apps SDK. A result with no error can arrive before the user agrees, and the view (one rendered instance of the app's UI) can't learn the user's decision from it. The text may still be waiting for the agent to allow it or to send it from the message box. The view therefore shouldn't treat an error-free result as evidence that Claude read the message. Aisha removes the mark and shows a neutral status, "Continue in the conversation."